Suppose a daily series and a single total, both requested with a start of 09:45 UTC, fail to agree. Claude Platform's beta Usage and Cost Analytics API moved the start differently in each case: back to UTC midnight for the read with `1d` buckets, and back to 09:00 for the read without a bucket width, which rounds to the hour. The end of the range is rounded down by the same rule. To make the reads comparable, place `starting_at` and `ending_at` on a boundary both reads leave alone, here UTC midnight.